**Protecting a generated report from sandbox expiry**

Imagine an agent that builds a report in its sandbox, and a workflow that needs the file weeks later. If it's left only in the sandbox, the report becomes unrecoverable 30 days after that sandbox's creation, together with installed tools and the remaining state. A Claude Managed Agents (beta) session resumed after that point begins in a fresh sandbox. To avoid losing the report, have the agent write it to outputs before day 30.